To know where a given operation lives in the Zoom Video SDK for Web, sort it by kind. Media actions go through the stream, as in `stream.startVideo()`, and that stream is available only after the session is joined. Features go through a `client.getXXXClient()` getter, for example `client.getRecordingClient()`. Event subscriptions go through `client.on()`. This is the TL;DR of the "Singleton Hierarchy: Navigation Guide" in the partner-built Zoom plugin, and it names the starting point for all of these as `ZoomVideo.createClient()`.